`config/tunnel-client.yaml`, in the deployment directory of a Docker Compose install of a Claude Enterprise MCP tunnel, contains the setting `proxy.url`, whose value should be `http://mcp-proxy:8080`. Verify it when the `local proxy` check of the tunnel client's `doctor` diagnostic command fails. For the same failure, also take the error from the proxy's logs and look it up among the proxy errors.